`CLAUDE.md`, `.claude/rules/`, `.claude/skills/`, `.claude/agents/` and `.claude/commands/` in a repository are all available in Claude Code cloud sessions. The reason is that a cloud session starts from a fresh clone, and these files and directories are part of it. Certain session types load less: a cloud thread in a project can skip skills, agents and commands, and PR Steward sessions and Approvals classifier runs also pick up less of the repository configuration than an ordinary cloud session does.